On the Amazon Bedrock endpoint that hosts the `InvokeModel` and `Converse` APIs, `bedrock-runtime`, long-term bearer tokens (Amazon Bedrock API keys) are stopped by a Deny statement with `Resource` set to `*` and a `StringEquals` condition for `LONG_TERM`. The prefix of the IAM names is shorter than the endpoint's name. The condition key is `bedrock:bearerTokenType`, and the action to deny is `bedrock:CallWithBearerToken`. Since the same token can reach Claude through `bedrock-mantle`, pair this statement with one for that endpoint. Neither statement prevents a long-term token from being generated.